`plugins` is a field of `ClaudeAgentOptions` in the Claude Agent SDK for Python that loads Claude Code plugins programmatically. It was added in version 0.1.5 together with the `SdkPluginConfig` type, which supports loading local plugins by path. With this field, SDK applications could extend their functionality using custom commands and capabilities defined in plugin directories.